**How do I see all my matters in the product-legal plugin, and which one I'm currently in?**

Run `/product-legal:matter-workspace list`. In Anthropic's claude-for-legal product-legal plugin, a matter is a folder that keeps one client or engagement's context apart from the others, and each one has a `matter.md` file. The matter-workspace skill tells Claude to enumerate `matters/*/matter.md`, read each file's front-matter or first few lines to get its status, and print a table with these columns:

| Slug | Client | Matter type | Status | Opened | Active |
|---|---|---|---|---|---|

The currently active matter is marked with `*`. Closed matters under `_archived/*` appear beneath a separate "Archived" heading, if any exist.